Nadia keeps personal project skills in `.claude/skills`, which her repository gitignores. Each time she starts a parallel session in a fresh copy of the project, she pastes the folder in by hand so that Claude can use them.

With Claude Code v2.1.277 or later, she can stop. The fresh copy is a git worktree, a separate checkout with its own branch. When a worktree checkout has no `.claude/skills` directory at its root, as happens when the folder is gitignored, Claude Code loads the main checkout's project skills in the worktree session.

Her pasting habit actually switches this off: in a worktree with its own `.claude/skills` directory, only that copy loads, and the main checkout's skills do not. The same read-through covers `.claude/agents` and `.claude/commands`. The v2.1.277 requirement is stated for skills.